Before Claude Platform's Workload Identity Federation accepts an identity provider's JWT, the token's header must identify a key that appears in the issuer's JWKS (JSON Web Key Set). Two situations break this requirement: the header names a key the set does not contain, or the header names no key. A token of the second kind is rejected by Anthropic outright. The header parameter in question is the key ID, `kid`.